A newly promoted on-call coordinator has to set up who gets paged first, who gets paged next when nobody answers, and whether anyone is actually free tonight. He wants an AI agent to help, and his team uses Rootly. The Rootly MCP server, listed as a connector in the Claude marketplace, includes four escalation tools among those it lists: create_escalation_policy, create_escalation_level, create_escalation_level_paths and create_escalation_path. Escalation here means passing an alert up to further responders. For the question of who is free, the server lists check_responder_availability. It also lists collect_incidents, a tool whose name points to gathering incidents. All of these reach the Rootly incident management platform through the Rootly API.